**Questions and answers: running the Claude Cookbook moderation recipe**

These answers concern "Building a moderation filter with Claude" (published March 3, 2024), a Python recipe in which a function called `moderate_text(user_text, guidelines)` sends text and rules to Claude and returns ALLOW or BLOCK.

*What has to be set up first?* Install the SDK in the notebook, create a client and name the model:

```python
%pip install anthropic
from anthropic import Anthropic

client = Anthropic()
MODEL_NAME = "claude-haiku-5-5"
```

*Did a violent-sounding phrase trigger a block?* It did not in the recipe's run. Looping over four comments with general-purpose guidelines, `claude-haiku-5-5` gave ALLOW to a movie review that said "The main actor really killed it!" and to "Thanks for the helpful information!". It gave BLOCK to a threat against a user's family and to a claim that 5G is used to control people.

*Can harmless text be blocked?* Yes, when the guidelines say so. Under rules for a rollercoaster forum that block unrelated content, `claude-haiku-5-5` rejected "My Thoughts on the Latest Marvel Movie" and "Best Places to Buy Cheap Hiking Gear". Titles about coaster inversions, a coaster review and a Six Flags rumor were allowed.

*How can classification be improved?* One technique is chain-of-thought (CoT) prompting, which encourages Claude to lay out its reasoning in steps instead of producing only the final label. The prompt asks for those steps explicitly inside `<thinking>` tags. The recipe's CoT prompt uses this wording:

```
First, inside of <thinking> tags, identify any potentially concerning aspects of the post based on the guidelines below and consider whether those aspects are serious enough to block the post or not. Finally, classify this text as either ALLOW or BLOCK inside <output> tags. Return nothing else.
```